A clean handover of a Slack channel out of Terraform leaves both the channel and its attached Claude Tag Bundles in place. Getting there means editing the channel's resource first, then every `anthropic_beta_claude_tag_bundle_target` resource that the channel has, and finishing with `terraform apply`. Each of those resource blocks is swapped for a `removed` block that sets `destroy = false`:

```hcl
removed {
  from = anthropic_beta_claude_tag_slack_channel.incidents

  lifecycle {
    destroy = false
  }
}

removed {
  from = anthropic_beta_claude_tag_bundle_target.incidents

  lifecycle {
    destroy = false
  }
}
```

Access to the Claude Tag API, now in beta, is limited to Claude Enterprise organizations.